A field marked `code_status: "unvalidated"` means no connector was available for the `via` named in its check, and the report names that gap. Where a connector does answer to `via`, the lookup yields `{code, code_status, display}` for the value. Lookups run once per distinct `(check.via, value)` pair, since duplicates across all records are removed first. This behavior describes the `terminology` check kind in clinical-note-extract, a skill in Anthropic's anthropics/healthcare repository.